**Does an earlier acknowledgment cover a signal that returns?**

In Anthropic's On-Call Kit it does not. An acknowledgment applies to the firing it answered. If the signal clears and later trips once more, the question of whether to page is decided afresh, and that decision is written to `paging-log.md` as a separate entry. The kit's ONCALL.md policy lists this among its paging-ladder states under the label "re-fire after ack".